The `interleaved-thinking-2025-05-14` beta on Claude Platform behaves differently on the two 4.6 models. On Claude Sonnet 4.6 it interleaves extended thinking, so Claude thinks between tool calls, but this use is deprecated and adaptive thinking is the replacement. On Claude Opus 4.6 the beta has no effect, because only adaptive thinking interleaves on that model.